Claude Opus 4.5 is priced at $5 per million input tokens and $25 per million output tokens. Its recommended replacement, Claude Opus 5.6, has lower base prices: $4 per million input tokens and $20 per million output tokens. Requests sent through the Batch API receive a 50% discount, and for Claude Opus 4.5 that discount applies to both input and output.